A request that reads a single Managed Agents thread can carry a version string, a list of beta values and a workspace ID in its headers. The version goes in `anthropic-version`, the betas go in `anthropic-beta` as an array of `AnthropicBeta`, and the workspace ID goes in `anthropic-workspace-id` as a string. These are the three optional headers of Get Session Thread, a beta endpoint of the Claude API.